**Walkthrough: tracing where a running value came from in self-hosted Claude Managed Agents**

Suppose the YAML settings file of a self-hosted Claude Managed Agents server contains this:

```yaml
server:
  addr: 0.0.0.0:8400
```

The dotted name for that entry is `server.addr`, since each dot stands for one level of nesting. Its default is `127.0.0.1:8400`. To confirm that the edit took effect, read the startup log, where the server lists the settings you set plus most defaults, each with the origin of its value. The expected line is:

```
server.addr=0.0.0.0:8400 (file)
```

Secrets are never printed in this listing; the server writes `***` instead.

If the line shows another value, use the precedence order. An environment variable overrides the file, and the file overrides the default.

*A variable may be winning.* Build its name from `CMA_` and the capitalized key, with two underscores for each dot, which gives `CMA_SERVER__ADDR`. Search the server's environment for it. Most settings have a variable, though not all do.

*A misspelled key is not the explanation.* The server does not skip unknown keys. Writing `adr` instead of `addr` would have stopped startup, with an error saying where the key is.

On the Docker Compose stack, avoid forcing a value through a variable. A setting that belongs in the settings file should stay there unless Anthropic's self-hosted documentation says to use the variable. When the file depends on that setting, `docker compose up` can fail, and the server is then left down.